**Telling the thinking modes apart in an integration**

A manually set `budget_tokens` value signals extended thinking, the mode that earlier Claude models used. Letting the model judge how much to think, nudged by the effort parameter, is adaptive thinking. Four models use the adaptive mode, with one difference in labeling: "always on" is attached to Claude Sonnet 5.6, Claude Opus 5.6, and Claude Fable 5.2, while Claude Haiku 5.5's entry reads simply "Adaptive".